**I'm an Owner, so why am I told a comment couldn't be loaded? Isn't that a permissions thing?**

Permissions aren't the cause. On the Security posture page in claude.ai, "This attestation may have a comment that couldn't be loaded." does not depend on your role, and an Owner might get it like anyone else. It also appears on every attestation, whether or not that attestation has a comment.

Resist clearing an attestation to make the message go away. The message can remain on every attestation after the clear, and clearing deletes any comment on the one you cleared, with no way to undo it. Reload the page and try again. If the message stays, contact your Anthropic account team.